**SPIRE selectors by runtime environment**

Selectors are the runtime attributes that a SPIRE registration entry maps to a SPIFFE ID, and the right ones for a Claude API workload vary with its location. A Kubernetes pod is typically selected by namespace and Kubernetes service account:

```bash
-selector k8s:ns:inference \
-selector k8s:sa:worker
```

A workload outside Kubernetes takes host-level selectors, for example `unix:uid:1000`. `unix:path` is available too, on one condition: the agent's unix workload attestor configuration must include `discover_workload_path = true`.